**Q: Streaming with `resumption` on, Anthropic Python SDK. What does the stop event carry when a block gets cut off?**

It carries a `BetaIncompleteContentBlock`. Version 2.25.0 of the Anthropic Python SDK (2026-12-22) made streaming handle incomplete blocks and replayed output. From that release, the `content_block` of the beta `content_block_stop` event can also be a `BetaIncompleteContentBlock`, and it is that type when a block was cut off with `resumption` enabled.

Resumption is the beta feature, used by sending the `resumption-2026-10-08` beta and enabling `resumption`, that continues a response that stopped at a limit. If you use it, your handler for the beta `content_block_stop` event should check for the incomplete type rather than treat every `content_block` as finished.